A tool that logs each per-user spend limit override it writes for a Claude Enterprise organization can take everything from the reply. The row's identifier is in `id` (such as `spl_01RsTuVwXyZaBcDeFgHiJk`), the member is in `scope`, and the value is in `amount`, a string in minor units of the `currency` (for example `"USD"`). The window is in `period` (`"monthly"`), and the timestamps are `created_at` and `updated_at`. These fields make up the `type: "spend_limit"` object that the Enterprise-only Spend Limits API returns from `POST /v1/organizations/spend_limits`.